# Three ways to hand out a finished plugin

Fatima has tested her project-tracking plugin in Claude Code, claude.ai and Cowork, and it works. Now she has to get it to people, and her audience could be coworkers, a few client teams, or the public.

A working Claude plugin can be distributed through three channels:

- **Your organization:** on Team and Enterprise plans, an Owner makes it available to members or installs it by default.
- **Your own marketplace:** list it in a Git repository's `marketplace.json`, and anyone given the URL can add it.
- **Anthropic's directory:** submit it from the developer portal at https://claude.ai/directory/manage so people can find and add it.

For coworkers, Fatima asks her Owner. Client teams get a marketplace URL. A public release goes through the directory.